**Official MCP Registry API**

The Official MCP Registry API is the REST API served at `https://registry.modelcontextprotocol.io`, the address of the Model Context Protocol (MCP) Registry. It is a superset of the MCP Registry API, the general term for an API implementing the OpenAPI spec that the MCP Registry defines. Its own OpenAPI spec can be downloaded from `https://registry.modelcontextprotocol.io/openapi.yaml`. The MCP Registry is currently in preview, so breaking changes may occur before general availability.